# Briefing: Model Settings for Cross-System Correction in the scvi-tools Skill

**Scope.** This briefing covers the model setup and tuning advice in the sysVI reference of the scvi-tools skill, which belongs to the bio-research plugin in anthropics/knowledge-work-plugins. A system is a technology, study or lab.

**Baseline.** The reference's pipeline function, `integrate_cross_system`, fits `scvi.model.SCVI` rather than a SysVI class. It sets `n_layers=2` and trains with `model.train(max_epochs=300, early_stopping=True)`. System membership is supplied through `categorical_covariate_keys=[system_key]`. The `batch_key` for batches within a system is passed only if `adata.obs` has that column, and is `None` if it does not.

**Sequencing depth.** Depth is a numeric quantity and goes in as a continuous covariate, computed as the `np.log1p` of total counts:

```python
adata.obs["log_counts"] = np.log1p(adata.obs["total_counts"])

scvi.model.SCVI.setup_anndata(
    adata,
    layer="counts",
    batch_key="sample",
    continuous_covariate_keys=["log_counts"]
)
```

**Too little correction.** If systems fail to mix, the troubleshooting table says that the effects are too strong. It advises using more genes and raising `n_latent`, the number of latent dimensions.

**Too much correction.** Over-correction is put down to a model that is too aggressive. The advice is to lower `n_layers` or use scANVI.

**Unbalanced cell types.** scANVI is also recommended in a second situation. The per-system cell type distribution is checked with:

```python
ct_dist = pd.crosstab(adata.obs["system"], adata.obs["cell_type"], normalize="index")
```

A very unbalanced result calls for considering either subsampling to balance the types or scANVI with labels to preserve rare cell types.